**Q: New here! I forgot `max_tokens` and Claude rejected my request. What is that error called in code? I also saw 422 listed somewhere and wondered if it gets the same class.**

Leaving out a required parameter such as `max_tokens` gives HTTP 400 from the Claude API. Status 422 has a separate class, so the two are caught independently. The Anthropic SDKs name them this way:

| SDK | 400 | 422 |
|---|---|---|
| Python, TypeScript, Ruby | `BadRequestError` | `UnprocessableEntityError` |
| Java, PHP | `BadRequestException` | `UnprocessableEntityException` |
| C# | `AnthropicBadRequestException` | `AnthropicUnprocessableEntityException` |

Neither belongs in retry logic. For your 400, check that `model` is a valid model ID, `max_tokens` is a positive integer, and `messages` is non-empty.